MT Newswires describes the news from its MCP server, offered as a plugin in the Claude marketplace, as "structured and machine-readable." The company says the server integrates into three kinds of systems: AI, trading and analytics. It also characterizes what the server provides as scalable, reliable, event-driven intelligence that originates in MT Newswires' global newsroom.